**Which models work with the Files API, and how do I use an upload in a message?**

*Total beginner here. I uploaded something to Claude and got an ID. Do I need a special model, and where does the ID go?*

No special model is required, as the Files API is available on every model. The ID you received is the `file_id`. In a Messages API request, you reference it in one of three content block types: `document`, `image` or `container_upload`.

The block has to suit the file. An image file placed in a `document` block, for example, returns a 400 error. The model must also support that kind of file: referencing a `file_id` works on all models that support the given file type, and images are supported on all current Claude models.